Dmitri maintains a warehouse's stock tracker, which runs at `app.internal` on the company network. He wants staff to see it inside an interactive panel in Claude, and when the name fails he considers using the machine's numeric address.

Neither will work. An MCP App can embed a website in its view (one rendered instance of its UI in Claude) by declaring the origin in `_meta.ui.csp.frameDomains`, but Claude refuses some hosts however they are written. Examples of refused hosts are:

* private-network names, such as `app.internal`
* IP addresses
* Anthropic's own domains
* wildcards over a suffix that unrelated parties share, such as `https://*.co.uk`

Adding a port doesn't get such a host accepted. With a custom connector, one added to Claude by URL, a single origin refused by Claude's check stops the whole view from opening, so Dmitri deletes that origin from `frameDomains`.